**Q: I added a matcher to my `Stop` hook in Claude Code. There's no error, yet the hook runs every single time. What did I get wrong?**

`Stop` has no matcher support. When you add a `matcher` field to an event without that support, Claude Code silently ignores it, which explains the missing error.

These hook events always fire on every occurrence:

- `UserPromptSubmit`, `Stop`, `PostToolBatch`
- `TeammateIdle`, `TaskCreated`, `TaskCompleted`
- `WorktreeCreate`, `WorktreeRemove`
- `MessageDisplay`, `CwdChanged`

You can delete the field without changing anything. If your handler should act only in some cases, have it inspect the JSON context that Claude Code passes in, on stdin for command hooks or as the POST request body for HTTP hooks, and decide from that.